"Is not carried over to the sessions Remote Control starts" is the wording of a Claude Code error about flag position. A global `claude` flag written before the `remote-control` verb never reaches the sessions that Remote Control starts. When the flag would restrict or configure those sessions, as `--settings`, `--setting-sources`, `--permission-mode`, `--disallowed-tools` and `--mcp-config` do, Claude Code refuses to start rather than drop it, and the error names the flag. This command is refused:

```text
claude --settings <file> remote-control
```